**Experienced with merge patches, so checking an edge case: when a nested multiagent setting gets a different `type`, are its old fields carried over?**

They aren't. For a Claude Managed Agents agent (beta), a `multiagent_20261001` update normally merges into a stored `multiagent_20261001` block, and omitted settings keep their values. A change of `type` on one setting is an exception. If you send a setting with a new `type`, such as `{"type": "disabled"}`, it replaces the stored setting, and each field you leave out takes its default instead of its earlier value. Other settings in the block that you don't send are still preserved. Whenever you change a setting's `type`, send along any non-default field values that you want it to have.